Fatima manages a customer support desk and has asked for a page that pulls team information from Zoom's booking tool. Her developer looked through the Scheduler permissions for one with "team" in its name and came back empty-handed.

No such Scheduler scope is listed. In the Zoom plugin's granular scopes reference, found in Anthropic's `knowledge-work-plugins` repository, the Zoom Scheduler "List team" endpoint has no team-specific scope. A scope here is the OAuth permission string matched to an API endpoint, and "List team" is matched to the same two as "Get schedules":

```
scheduler:read:get_schedule
scheduler:read:get_schedule:admin
```

The developer should request one of these two for the team call. An app that already holds the scope for "Get schedules" holds the one listed for "List team" as well. The similar-looking `scheduler:read:list_schedule` belongs to "List schedules" and is not the scope given for teams.